**Timeline: one unattended hill-climb round on an ephemeral machine**

This sequence follows a single round of the `/claude-api hillclimb` loop, which changes a Claude-powered app and rescores it on a fixed eval. The round runs headless on a CI runner that is discarded afterward, and its files go to a `vN/` directory.

**While cases are landing.** No score is announced. The difference from the previous round may look positive now and turn negative when the batch finishes. If a progress figure has to go out, it is flagged as `N/total`.

**When the last case lands.** The score becomes reportable, and the round can be recorded.

**Totaling the budget.** The runner has no spend counter to consult. The total is recalculated as `sum(cost_usd)` across every `vN/results.jsonl`, and the billed `usage` of failed attempts in each variant's `errors.jsonl` sidecar is added, since failed spend is still spend.

**Writing the record.** The status table, with one row per round, is written at the top of `narrative.md`. It is the per-round record, and it exists on disk although nobody is watching a chat.

**Reporting.** Where a chat message is sent, it leads with one line shaped like "v3 test 0.71 -> 0.74, change: <one line>".

**Before the machine goes away.** The round's `vN/` is copied to storage that outlives the runner. A remote session or any other ephemeral environment needs the same copy for each round.

**Later.** A user or a resumed session reads `narrative.md` directly, or through the full report viewer's NARRATIVE panel, and sees the state of play in one screen, provided the file was kept current.